Omar works on embedded firmware and long ago configured Claude Code to approve isolated shell commands for him. He now works in auto mode, the permission mode where a classifier reviews actions, and he can't tell which mechanism is approving his commands.

His settings include:

```json
{
  "sandbox": {
    "enabled": true,
    "autoAllowBashIfSandboxed": true
  }
}
```

In Claude Code v2.1.345 and later, `sandbox.autoAllowBashIfSandboxed` doesn't approve commands in auto mode. On those versions, being sandboxed doesn't earn a command this setting's approval while auto mode is active.

The key can still have an effect there. Omar's builds read a toolchain folder outside his project. If `permissions.blockReadsOutsideWorkingDirectories` is also on, `sandbox.autoAllowBashIfSandboxed` can change whether he or the auto mode classifier reviews a command that reads outside his working directories. If those reads go to a reviewer he didn't expect, he should check both settings together.